The Changelog of the Model Context Protocol (MCP) Governance Working Group charter opens with three entries. The initial charter was dated 2026-05-06. On 2026-10-08 it was aligned with the WG/IG model from 2026-09, where WG and IG stand for Working Group and Interest Group. Core Maintainers approved the charter on 2026-10-11, three days after that alignment.